Unexplained gaps in a month-end close often trace back to Shopify, according to Anthropic's small-business plugin, because orders, payouts and fees do not all land the same way. For that reason the plugin's reconciliation skill gives the matching of Shopify settlements against the ledger the standing of "a first-class leg" of the close. That skill is `month-end-prep`, and it documents the Shopify mapping in `reference/v2_sources.md`.